`max_retries` controls the automatic resends that a Claude SDK client makes; set to `0` on the uploading client, it gives one request per call. The name is `maxRetries` in TypeScript and PHP, `.maxRetries()` in Java, `MaxRetries` in C# and `option.WithMaxRetries()` in Go. By default, the SDK and the `ant` CLI can send a Plugins API upload up to three times and show only the last response. A final `429`, or a `409` with no `error_code`, then needs a check for a stored upload before any resend. The CLI has no option that disables retries.